**The `-cert-renew` CronJob**

The cert-renew CronJob, named after the Helm `fullname` with the suffix `-cert-renew`, renews the server certificate of a Claude Platform MCP tunnel (research preview). Anthropic's Helm chart deploys it when programmatic access through Workload Identity Federation is used. It runs `setup renew-cert` daily at `serverCert.cronSchedule` and does nothing unless expiry falls within `serverCert.renewBefore`, which defaults to 30 days. Monitoring expiry and confirming that renewal completed remain the operator's responsibility.

```yaml
serverCert:
  cronSchedule: "0 0 * * *"   # default, UTC
```